**Decision guide: renew, rotate or re-provision an MCP Tunnel**

A Docker Compose deployment of MCP Tunnels (private beta), which links Claude to MCP servers in a private network, receives its credentials once at provisioning. Running `read -rs API_TOKEN && export API_TOKEN` and then `docker compose run --rm setup` creates the tunnel via the Tunnels API, generates a CA and server certificate, registers the CA with Anthropic and fills `./tunnel-data/`. The domain is read with `sudo cat tunnel-data/tunnel-domain`, and the API token is revoked before anything else happens. After that, three situations call for three different actions.

**The server certificate is nearing 90 days old: renew it.** It is valid for 90 days, so act before expiry.

```shell
docker compose run --rm setup renew-cert --output=dir:/data
```

The MCP Gateway, the Anthropic-provided routing component, checks the file every 30 seconds and reloads it on change.

**You want a new tunnel token: rotate it.** Increment `--token-version` in `docker-compose.yaml`, get a fresh API token and run the commands below, which also bring up cloudflared, Cloudflare's tunnel agent, with the new value. Revoke the API token when rotation completes.

```shell
read -rs API_TOKEN && export API_TOKEN
docker compose run --rm setup
export TUNNEL_TOKEN=$(sudo cat tunnel-data/tunnel-token)
docker compose up -d cloudflared
```

**You suspect a compromise of credentials, TLS keys or anything else: replace the tunnel.** Stop at once with `docker compose down --timeout 0` (`helm uninstall` on Kubernetes), remove the MCP servers under Organization Settings → Connectors, archive the tunnel via the API and contact Anthropic. Then provision a fresh tunnel, rotate the OAuth tokens on your MCP servers and review the logs before restoring service.